**Q: I asked for tiered worksheets. Am I right that the student copies won't say "below grade level" on them?**

Yes, that is how the `k12-lesson-plan-creation` skill in Anthropic's anthropics/k12-teacher-skills repository handles it. When a teacher asks for leveled or tiered student materials, the skill labels them Group A, Group B and Group C. Group A corresponds to below grade level, Group B to at grade level, and Group C to above grade level. The wording about levels stays in the teacher-facing documents, so the student pages carry the group letters.